`injection failed ("<connection name>")` begins the reason of an HTTP 502 in Claude Tag's federated agent access. Most often it means the system that Claude's identity token was presented to refused the exchange. For an AWS role, AWS refused `AssumeRoleWithWebIdentity`. For a Google Cloud identity, Google Cloud's token exchange refused the token. For an authorization server, the server answered the grant with an error. The reason doesn't say why the exchange was refused, but your own logs can.